Code that calls Claude through the Converse API on Amazon Bedrock's `bedrock-runtime` has no access to on-demand tool discovery and must switch to the InvokeModel API to get it. The feature at stake is the tool search tool. Outside `bedrock-runtime`, it is offered through the Messages API on Microsoft Foundry, Claude Platform on AWS, Amazon Bedrock, the Claude API, and both the Google managed and Anthropic managed forms of Claude Models on Google Cloud.